Text typed by a user may contain double quotes, and a Claude Code plugin writing that text into a settings file puts it inside a quoted frontmatter value such as `user_setting: "$SAFE_VALUE"`. Before the write, each quote is escaped with a backslash:

```bash
SAFE_VALUE=$(echo "$USER_INPUT" | sed 's/"/\\"/g')
```

`USER_INPUT` is the raw text and `SAFE_VALUE` the escaped version. This step is listed as "Sanitize User Input" among the security considerations of the plugin-settings skill in the plugin-dev plugin (anthropics/claude-plugins-official).